**Can I skip the beta by picking an older Claude model for my agent?**

*My thinking: `claude-opus-5-6` is new, so reusable agents on it are probably beta, but on something like `claude-opus-4-6` they should be stable by now. Right?*

Model choice has no effect on the status. Agent configurations in Claude Managed Agents are in beta on every model, older and newer alike. An agent configuration is the reusable, versioned definition that bundles a model, system prompt, tools, MCP servers and skills, and that you reference by ID when you start a session. Whether its `model` field says `claude-opus-4-6`, `claude-sonnet-5` or `claude-opus-5-6`, you are using a beta feature, and it requires the beta header `managed-agents-2026-04-01`. Choose the model that suits the agent's work.